A Claude Managed Agents session aimed at a self-hosted environment sits in that environment's queue until a worker claims it, and with no worker connected it stays queued rather than failing. How you supply that worker, the process on your infrastructure that runs the agent's tool calls, is a deployment choice. One pattern is a process that never shuts down, known as an always-on worker. The other triggers workers from webhooks. Both apply to self-hosted sandboxes, which are in beta.